**Q: Once the review board has approved our protocol, we're clear to begin, aren't we? I assumed participant handouts don't need their sign-off.**

That assumption doesn't match the NIH/FDA clinical protocol template in the clinical-trial-protocol skill of Anthropic's anthropics/healthcare repository. Under Section 10.1.1, Informed Consent Process, it says that prior to the beginning of the trial the investigator should have written approval from the Institutional Review Board (IRB) for three things: the protocol, the written informed consent form or forms, and any other written information to be provided to the participants. A handout given to participants is written information of that kind, so its written approval should also be in hand before the trial starts.